Late in a physics tutoring project, a student developer named Wen sees something odd. Her script asks Claude "What is quantum computing?" through the Anthropic API and gets a good response. It then sends a new request containing only "Write another sentence", and the reply is about a topic that has nothing to do with physics.

This is the pitfall of stateless requests, meaning requests that carry no memory of earlier ones. The second call held three words and nothing else, so Claude had no idea what "another sentence" referred to and wrote about something completely random. The fix is to resend the context. Wen's second request should contain the original question as a user message, Claude's reply as an assistant message, and the follow-up as another user message, all in one list.